Different calls in one Go program can need different retry counts, for example a nightly summary job that should try harder than the rest. The Anthropic Go SDK handles this without a second client. Set the general count when constructing the client, then add the same setting after the request parameters of the call that differs; the per-call value wins for that request. Both levels use `option.WithMaxRetries()`.

```go
client := anthropic.NewClient(option.WithMaxRetries(1))

message, err := client.Messages.New(
	context.TODO(),
	anthropic.MessageNewParams{
		MaxTokens: 1024,
		Messages: []anthropic.MessageParam{
			anthropic.NewUserMessage(anthropic.NewTextBlock("Summarize today's tickets.")),
		},
		Model: anthropic.ModelClaudeOpus5_6,
	},
	option.WithMaxRetries(5),
)
```